**Q: How can `prefix_diff.py` compare a request from before compaction with one from after, when the start of the history is completely different?**

It finds a shared anchor. `prefix_diff.py`, the script used in preserved-thinking migration to compare captured Claude API requests, handles on-demand compaction (beta `compact-2026-09-04`) by aligning on a kept `thinking` block that both requests carry. From there it compares the later request against the earlier one.

Placement of the summary matters to the script. It checks the kept turns only when the `compaction` block is sent as an `assistant` message of its own:

```python
{"role": "assistant", "content": [compaction_block]}
```

The API also accepts the block as the first content block of the first kept message, but the script does not check the kept turns in that form.